**Q: Both `build-report.mjs` and `build-report-lite.mjs` exist in my copy of the claude-api skill. I've been picking lite because it sounds simpler. Fine?**

Switch to the full one. The `/claude-api hillclimb` loop, which improves a Claude app round by round against a fixed eval, uses `shared/evals/report/build-report.mjs` whenever that file is on disk. The lite builder, `shared/evals/report/build-report-lite.mjs`, is the fallback for when it isn't.

Either script runs under `node` or `bun` and takes the flow directory, `.claude/hillclimb/<flow>/`, as its target:

```
bun shared/evals/report/build-report.mjs .claude/hillclimb/<flow>/
```

Both script paths are relative to the skill's base directory rather than your project root, so resolve them from there when you run the command.